An IT administrator keeps an inventory of everything her colleagues add to Claude, and each entry records the exact names of the tools involved. A renewals specialist has asked to connect Claude to live customer data on sentiment, risk and engagement, so the administrator needs the tool names for a new entry.

The request concerns Gainsight (Staircase AI), a plugin in the Claude marketplace that brings in live customer intelligence from Gainsight's Staircase AI. Its listing has a heading called "Tools," and two names appear under it:

```
staircase_query
staircase_fetch_evidence
```

Both names are lowercase, use underscores and begin with the prefix `staircase_`. The administrator copies `staircase_query` and `staircase_fetch_evidence` into her inventory as the two tools that the Gainsight (Staircase AI) listing names.